If Claude Code refuses `AskUserQuestion` although an allow rule covers that built-in tool, check whether the session is in `dontAsk`, the permission mode that denies instead of prompting. The same mode rejects MCP tools carrying the `_meta["anthropic/requiresUserInteraction"]` marker, since it has no way to gather the answer their approval card requires. Calls matched by an explicit `ask` rule are refused as well. So are connector tools an organization configured as `ask`, provided that organization setting reaches Claude Code in the session.